**An alternative to maintaining pinned Claude Tag subjects**

Agent IDs in Claude Tag can change, so a list of exact subjects needs upkeep. Where that upkeep is impractical, federated agent access allows a looser rule: admit any subject beginning with your **Subject prefix**, which is `wimse://identity.anthropic.com/org/<your organization ID>/agent/`. Prefix matching is the least the subject check should do. The sample gateway expresses it in `config.yaml` as an entry named `organization_principals`.